Finding people who might become fellows and reviewing the fellowship applications that come in are two separate jobs at Brian Impact Foundation, a nonprofit focused on solving social problems with technology. Anthropic's case study reports that the foundation's team handles both use cases with one platform that uses Claude, the Benevolence Enhancing Expert System, known as BEES.